Typing a new prompt timeout on the Inference hooks settings page of a Claude Enterprise organization isn't enough: click **Save changes** to keep the new **Prompt verdict timeout (ms)**. The failure handling choice needs no such click, since **Mode** saves the moment you select an option. If you change neither after first saving the endpoint for your AI security server, you are running the defaults, namely 5,000ms for a prompt verdict and **Allow the request** as the **Mode**.